**Who the nextflow-development skill is for**

The `nextflow-development` skill in Anthropic's Bio-Research plugin states its target users directly: bench scientists and researchers without specialized bioinformatics training who need to run large-scale omics analyses. It names three such analyses, which are differential expression, variant calling and chromatin accessibility analysis. The skill serves this audience by running nf-core bioinformatics pipelines on local or public sequencing data.